**New here. How do I actually save a rule so Claude follows it across our Slack channel? Is there a file to edit?**

You tell Claude in Slack. Claude Tag, Anthropic's hosted Slack app, has channel memory, which is the set of instructions Claude keeps for one channel and reads in every session there. To add a convention, tag Claude and ask it to remember:

```text
@Claude remember for this channel: reports go out as tables
```

That message puts the table convention in the channel's memory, so it persists beyond the thread you wrote it in. Use this for channel conventions. The file you may be thinking of, `CLAUDE.md`, is where repository conventions belong.